A freelance game developer spends his mornings in Claude Code and his afternoons using Claude elsewhere. He has heard that his Apple calendar, notes and mail can be brought into Claude, and he wonders whether he reaches them the same way in both settings.

He does not. The Outliner plugin, which brings Apple Notes, Reminders, Calendar, Contacts, Messages and Mail into Claude through Outliner Pro on a Mac, has two ways in, and the choice depends on where the person is working:

- In Claude Code, it is used through the `outliner` command.
- Everywhere else, it is used through the Outliner connector.

For this developer, that means the `outliner` command during the morning coding sessions and the Outliner connector in the afternoon, once he has left Claude Code. Both routes go through Outliner Pro on his Mac.